A gardening-advice app has an assistant that should read plant-care pages online before answering. Its Go developer chose restricted networking for the workspace, reasoning that web lookups happen elsewhere and would be unaffected. The lookups return nothing.

The cause lies in how Claude Managed Agents (beta) treats `limited` networking on an environment, the configuration of the agent's sandbox. Web search and web fetch do run outside the sandbox, but the environment's allowed-hosts list still applies to them. When that list has no hosts, the tools return no pages and no search results.

The fix is to add the hosts that the agent needs to the list. Its spelling depends on the SDK language:

| Language | Name |
| --- | --- |
| Go, C# | `AllowedHosts` |
| Java, PHP | `allowedHosts` |
| Base name | `allowed_hosts` |

This developer therefore fills in `AllowedHosts` with the plant-care hosts.